Four needs go beyond simply attaching a Model Context Protocol (MCP) server through the beta MCP connector in the Claude Messages API. To apply a setting to all of the server's tools, fill in the `default_config` object. To change that setting for one tool, put the tool's name as a key in the `configs` object. A prompt caching breakpoint for the toolset goes in the `cache_control` object. Pinning a copy of the server's tool list uses the `tools` array, available only with beta header `mcp-client-2026-09-15` or `mcp-client-2026-11-21`. All four are optional fields of the `mcp_toolset`.